A helpdesk developer downloads every connector ask in the company and then loops through the results to keep only the ones still undecided. He also wants to narrow the list to particular people or particular connectors.

List Connector Requests (`GET /v1/organizations/connector_requests`), in the beta Connectors API for Claude Enterprise organizations only, can filter on the server. A Connector Request gathers members' asks for one connector in claude.ai's directory, and three optional array filters combine. `actor_ids[]` keeps those that the given members asked for, taking at most 100 user IDs prefixed `user_`. `directory_connector_ids[]` takes at most 100 directory connector IDs prefixed `mcpd_`. `status[]` accepts `approved`, `denied` or `pending`, and omitting it returns all statuses.

```bash
curl -g "https://api.anthropic.com/v1/organizations/connector_requests?status[]=pending&actor_ids[]=$USER_ID" \
    -H 'anthropic-version: 2026-10-21' \
    -H 'anthropic-beta: ce-connectors-2026-09-16' \
    -H "Authorization: Bearer $ANTHROPIC_API_KEY"
```

This call returns the pending Connector Requests that the member in `$USER_ID` asked for.